Users of a garden-pond design assistant can flip two toggles mid-project: "show reasoning" and "skip reasoning." Each project is a message thread, sent with the `thread` field of the Claude API. Only one toggle can work inside an existing thread.

For a message thread, `thinking` is fixed apart from `display` and `block_binding`. The "show reasoning" toggle maps to `display`, so it can change from one request to the next:

```json
{"thinking": {"type": "adaptive", "display": "summarized"}}
```

A later request can send `"omitted"` to leave the thinking blocks empty. The "skip reasoning" toggle would change `type`, which is part of the fixed configuration, so it belongs on the screen where a project starts. The other adjustable field, `block_binding`, is part of preserved thinking and needs the `thinking-binding-controls-2026-08-01` beta.